**One letter separates Java from PHP**

Java and PHP agree on `guestPolicy` and `replyMode` but split over the setting for where sessions run: Java ends it with `Id` (`environmentId`), PHP with `ID` (`environmentID`). C# and Go capitalize the first letter throughout, giving `EnvironmentID`, `GuestPolicy` and `ReplyMode`. Underneath, these spellings map to `environment_id`, `guest_policy` and `reply_mode` in the Claude Tag API, which is in beta and available only to Claude Enterprise organizations.